**Questions from former Max 20x subscribers about the Claude Ultra plan**

**My plan now says Ultra. Did I change something?**
No. Anthropic renamed the Claude Max 20x plan to the Ultra plan, and existing Max 20x subscribers move over automatically.

**Will I pay a different amount?**
The move from Max 20x to Ultra carries no price change.

**Ultra has no five-hour limit for verified accounts. How do I get verified?**
There is nothing to submit. Anthropic verifies Ultra accounts on its own, using factors like your account and payment history, as a way to help prevent fraud and abuse. An account that isn't verified yet has a temporary limit, which Anthropic removes automatically once verification happens.

**Does confirming a phone number count?**
It does not. Phone verification at checkout is a separate step and leaves the temporary limit in place.

**Where can I see my status?**
Go to Settings > Usage. If the page shows no Current session bar, your Ultra account is verified.

**Once verified, is my usage unrestricted?**
No. Weekly limits still apply, and Anthropic may add others at its discretion, such as weekly and monthly caps or limits on model and feature usage. These exist to manage capacity and give all users fair access. Uninterrupted service is not guaranteed.